**Q: I keep searching for a Helm chart called `mcp-tunnel` for the Claude Enterprise MCP tunnel. Is that the chart's name, and what digest should it have in 3.0.0?**

The chart is named `tunnel`. You probably picked up `mcp-tunnel` from the command `helm list -n mcp-tunnel`, where it is the value passed to `-n`.

In release 3.0.0 of the MCP tunnel stack, released December 15, 2026, the Helm chart had these details:

- Name: `tunnel`
- Version: `3.0.0`
- Digest: `sha256:0a37c8cdadc366611c92db24d0c13bb616484d036acf7454b1d275fe9d92aa17`

That digest belongs to the chart only. The release's two images, `tunnel-gateway` and `tunnel-client`, carried separate versions and digests. The chart version also gives the release its name, which is why both read 3.0.0.